**Q: I set up a few recurring jobs through Dispatch. Should I just recreate all of them now that it's shutting down?**

Check your scheduled tasks before recreating anything, because some may still be active. What happens to a task made in Dispatch, the retired Claude Cowork beta feature, depends on where it lives. If it's still on your computer, it stops running when Dispatch turns off for your account. If it already moved to the cloud, it carries on running. Review your scheduled tasks in Claude Cowork, see which ones are in the cloud, and set up again only those that stopped.